An error `tool_result` in programmatic tool calling is a result block whose `content` string describes the failure. The Claude API feature lets Claude's code call tools through code execution version `code_execution_20260120` or later. When the tool fails, the application sets `tool_use_id` to the ID of the pending call and puts the error text in `content`. Claude's running code receives the text and can handle it.

```json
{
  "type": "tool_result",
  "tool_use_id": "toolu_abc123",
  "content": "Error: Query timeout - table lock exceeded 30 seconds"
}
```